**Troubleshooting: shell state disappears between Claude bash tool calls**

*Symptom.* An agent using the Claude API bash tool (`bash_20250124`) requests a command that changes directory or sets an environment variable. The following command behaves as though that never happened.

*Background.* With the bash tool, Claude asks for commands and your application executes them. The Claude API is stateless, so it holds no record of your shell and passes nothing about it from one request to the next. When the session starts, how long it runs and when it restarts are all determined by your code.

*Cause 1: a new process per command.* The tool expects one bash process that stays alive across tool calls. Inside that process, the working directory and environment variables carry forward, and files written by one command are available to the next. Check whether your handler launches a fresh shell for each call, and switch to a single long-lived process if it does.

*Cause 2: a restart took place.* Look in your logs for a tool input of `{"restart": true}`. The correct handling is to kill the shell, start another, and confirm this in a `tool_result` block. The new session begins clean. Its predecessor's working directory, environment variables and running processes are gone, so the loss is expected in this case.

*Cause 3: several calls were split up or reordered.* One response can hold multiple `tool_use` blocks, each naming a command. Execute them in the order given, all in the same session, and send every result back together in a single `user` message.